A backend developer, Lin, loads Claude settings history into a database table whose before and after columns are typed as booleans. An insert failed when an administrator changed which environment Claude Code uses by default.

That update holds text. In the Compliance API response from `GET /v1/compliance/activities`, a `ClaudeOrganizationSettingsUpdated` activity records a change to the Claude Code default worker environment setting with `type` `"claude_code_default_worker_environment_id"`. A change to the Claude Code default worker pool setting uses `"claude_code_default_worker_pool_id"`. For both, `current_value` and `previous_value` are optional strings or null, unlike the many boolean settings in the same `updates` array. Lin can route these two types to nullable text columns, checking `type` before deciding how to store each value.